Setup for a sports-club match-report writer was spread over several evenings, and its developer skipped two screens along the way. Before inviting a first club to pay for its own Claude usage, he wants to know whether anything is missing.

The app's page in the Claude Console answers this for Linked billing (beta on Claude Platform). He checks these points:

* The page shows no warning that the app can't authenticate.
* **Client authentication** displays his identity provider and its **Expected audience**.
* That tab also displays the operator service account, which bills customers, and the app's default workspace.
* **Permissions** displays `billing:attribution` turned on under **Billing**.
* **Permissions** displays **Offline access** turned on, which applies only if he chose to get refresh tokens.

After his last saved change, he waits a few minutes before linking the club.